**Interview question: wrap Claude's server tools in one function (Claude Messages API, Python SDK)**

*Prompt to the candidate:* "Server tools such as code execution run in a server-side loop that can stop early with `stop_reason` `pause_turn`. Write a function that takes a question and a tool list and carries the turn forward."

*A strong answer:*

```python
def handle_server_tool_conversation(client, user_query, tools, max_requests=5):
    messages = [{"role": "user", "content": user_query}]
    container_id = None

    for _ in range(max_requests):
        response = client.messages.create(
            model="claude-opus-5-6",
            max_tokens=4096,
            messages=messages,
            tools=tools,
            container=container_id,
        )
        if response.stop_reason != "pause_turn":
            return response
        messages.append({"role": "assistant", "content": response.content})
        if response.container:
            container_id = response.container.id

    return response

response = handle_server_tool_conversation(
    client,
    "Use the code execution tool to find the 1,000th prime number.",
    [{"type": "code_execution_20250825", "name": "code_execution"}],
)
```

*What to listen for.* The candidate seeds `messages` with the user's query, starts `container_id` at `None`, sends identical `tools` each time, and exits when the turn is no longer paused or the cap is reached.

*Follow-up: why track the container?* Its ID lets the next request keep files created earlier in the turn. A continuation sent without the ID gets a fresh container and loses them.

*Follow-up: can the caller trust the return value as the full answer?* Not entirely. It contains only the turn's last portion, so rendering the whole turn or continuing the conversation requires keeping the paused responses. After five paused requests it also still has `stop_reason` `pause_turn`, which the caller should test.

*Follow-up: when is this function the wrong tool?* It doesn't fit requests that enable Resumable Messages, which are in beta. Those continue a pause with the resumption token, and leaving the token out of such a continuation can produce a 400 error.